A consultancy's developer builds a grid of Claude Enterprise roles against product features. One role that clearly has broad access shows an almost empty line, because the code ticks only features that are named in a row.

The Admin API endpoint `GET /v1/organizations/rbac_roles/{rbac_role_id}/permissions` does not expand blanket grants. Such a grant is a permission on an `organization` resource that appears as one row, in either of two variants. The action `capability_access_all` means every product feature. The action `capability_access_all_ga` means every stable feature, that is, those not labeled beta or research preview.

```json
{
  "type": "rbac_role_permission",
  "resource": {
    "type": "organization",
    "organization_id": "12345678-1234-5678-1234-567812345678"
  },
  "action": "capability_access_all_ga"
}
```

The grid should tick everything the variant describes, beyond the features named elsewhere. Model access, `permission_`-prefixed admin-panel permissions and `inference_hooks_inspection` fall outside both variants.